**Unfinished turns after the servers start**

Unfinished turns on a restored self-hosted Claude Managed Agents server can restart the moment the servers come up, and their model calls and MCP calls restart with them. That happens before an administrator has had the chance to pause agents again. For a vault credential that the agent must not touch even for a few minutes, act before the restore: revoke it at the service that issued it.